If a Claude Enterprise organization sets a single retention period for all of its data, that schedule also governs the deletion of its surveys and the responses to them. Organizations using customer-managed encryption keys can turn the survey feature on as well, Anthropic said on October 28, 2026. Anthropic's access is limited to what is necessary to operate the service, because this content is treated as the customer's data. These terms apply to in-app surveys.